A product manager at a home appliance brand must choose how her agents will view customers' pages. Designers want a fully custom agent screen, while engineering would accept a ready-made one. She needs to know what each path commits the team to.

The Zoom Cobrowse SDK has two distribution methods, described in the `zoom-cobrowse-sdk` skill of the partner-built Zoom plugin (anthropics/knowledge-work-plugins). CDN suits most use cases. The agent side is a Zoom-hosted iframe, and the PIN, the code a customer shares so an agent can connect, is generated automatically.

The npm method is for a custom agent UI with full control, built as a custom npm integration. It must use BYOP mode, short for Bring Your Own PIN, which CDN does not need. Choosing the designers' custom screen therefore means npm plus BYOP, while the Zoom-hosted iframe means CDN with automatic PINs.